**Q: There's an endpoint that has no typed method in the Anthropic Python SDK. Do I need a separate HTTP library to call it?**

No. The SDK is typed for the documented Claude API, but it can call undocumented endpoints too. Use `client.get`, `client.post`, or the method for another HTTP verb directly on the client:

```python
import httpx2
from anthropic import Anthropic

client = Anthropic()

response = client.post(
    "/foo",
    cast_to=httpx2.Response,
    body={"my_param": True},
)

print(response.json())
```

Here `/foo` stands in for your path, `cast_to=httpx2.Response` names the response type, and `response.json()` reads the result. Options set on the client, such as retries, are respected for these requests, so they follow the client configuration you already have.